**We map identity provider groups to seat tiers, and I'd love a before-and-after view whenever somebody edits those mappings. Is that in Anthropic's compliance feed, or do I have to snapshot it myself?**

The feed can give you both sides. In the Compliance API, `GET /v1/compliance/activities` returns an `org_sso_seat_tier_mappings_updated` activity when an organization's SSO seat tier mappings are updated. It has two arrays of identity provider group to seat tier mappings: `previous_mappings` holds them as they were before the change, and `current_mappings` holds them as they stand afterward. Comparing the two shows what was edited. Both arrays are optional and nullable, so handle the case where either one is missing or null.